**Stops and script-ending errors**

An agent's turn in Claude Managed Agents can be cut short in two ways that matter for async tools, the mode in which the agent works through scripts that make tool calls. Managed Agents is in beta and uses the header `managed-agents-2026-04-01`.

The first way is a *stop*. Examples are a refusal, a `billing_error`, the tool use limit and the compaction limit. After most stops, the scripts stay open and continue with no time limit. The thread stays `running` while they work, so runtime accrues until they finish or you interrupt the agent.

The second way is an error that doesn't count as a stop. Here the server ends the thread's scripts and closes their calls, including calls that wait on you. Closing a call means writing a result with `is_error` set to `true`. Two such errors are:

- A `session.error` event that ends the turn because of a safety check by Anthropic.
- An `exhausted` error raised because the thread isn't allowed to run, or isn't allowed to use its model.

The word `exhausted` describes a `session.error` event whose `retry_status` has the type `exhausted`. That type alone doesn't tell you which group an error belongs to, because the cause decides. The two documented causes of `model_request_failed_error` show this. Each is an `exhausted` error from a model request, so on the primary thread each is a stop. New calls from the scripts can run, and your next message leaves the scripts open.

A thread that is barred from its model also reports an `exhausted` error, yet it loses its scripts. The errors named above are examples of the script-ending group and may not be all of it.